Two things arrive while a shift-scheduling agent for a restaurant, running on Claude Sonnet 5.5, waits for a tool: the manager types a new request, and the app has a reminder of its own. Where does each one go?

On Claude Sonnet 5.5 and Claude Haiku 5.5, the user's words belong in the same `user` message as the tool results, as a `text` block after the last `tool_result`. These models might ignore user input relayed through a system message right after a tool result. The application's notice goes in a system message after that `user` message:

```json
[
  {
    "role": "user",
    "content": [
      { "type": "tool_result", "tool_use_id": "toolu_01", "content": "Friday roster loaded" },
      { "type": "text", "text": "Also give Dana Saturday off." }
    ]
  },
  { "role": "system", "content": "The roster locks at 6 p.m. today." }
]
```

These two messages follow the assistant turn containing the `tool_use` block in the Claude Messages API request. Never put a notice and the user's words in the same block.